Verification is the last step of any change that invalidates the Claude prompt cache. Once the thinking configuration, `effort`, or output format has been altered, look at cache reads on the Claude API requests that follow and confirm they have not dropped. A lower figure calls for finding the point at which the request prefix stopped matching, and the tool that shows that point is cache diagnostics.